**Putting a time limit on unattended retries in Claude Code**

Claude Code's unattended retry mode, `CLAUDE_CODE_RETRY_WATCHDOG`, keeps waiting when requests return 429 or 529 errors. A person who runs Claude Code unattended may want that wait to end after a bounded time. Version 2.1.295 (October 8, 2026) supplied a control for it, covering both error codes: the environment variable `CLAUDE_CODE_RETRY_WATCHDOG_MAX_WAIT_MS`.